Linked billing, the beta feature that lets a Claude API product bill usage to a customer's Claude Platform organization, gives the customer two controls. The customer can set a monthly spend limit for each product, although the limit isn't exact, and can unlink at any time. To measure progress toward a limit, Anthropic uses list prices. Anthropic announced the beta on November 17, 2026.